What the brand stands for, what it wants to achieve, and which trade-offs it will accept become the things a digital team defines once a website can reason for itself. Today's work looks different: much of it goes to page design, customer journey maps, and tuning individual conversion points, all settled well ahead of the customer's arrival. This contrast is the view of Netomi President Justin Wexler, whose company makes ADX Studio, a product that adapts a brand's site to each customer.